Status 429 (Too Many Requests) from the Claude API doesn't normally reach the calling C# code on the first try. The request is sent again, up to two more times, for at most three attempts. The same handling applies to 408 (Request Timeout), 409 (Conflict), any 5xx server error, connection errors and timeouts. This is the default retry behavior of the Anthropic C# SDK and needs no configuration. An `x-should-retry` response header, if present, takes priority over the status.